An internal dashboard at a tutoring company shows bulk Claude jobs, and its Go developer has been asked for two buttons, "stop" and "remove". He planned to wire both to one function and wonders whether the API treats them as a single action.

It doesn't. The jobs are message batches, and the Anthropic Go SDK (anthropic-sdk-go) has separate methods for cancelling and deleting one. `client.Messages.Batches.Cancel` sends POST /v1/messages/batches/{message_batch_id}/cancel and returns `(*anthropic.MessageBatch, error)`. `client.Messages.Batches.Delete` sends DELETE /v1/messages/batches/{message_batch_id} and returns `(*anthropic.DeletedMessageBatch, error)`. Each takes the batch ID as a string, followed by its own parameter type. Because the return types differ, the two handlers need different variables.

```go
// "stop" button
batch, err := client.Messages.Batches.Cancel(ctx, messageBatchID, anthropic.MessageBatchCancelParams{})

// "remove" button
deleted, err := client.Messages.Batches.Delete(ctx, messageBatchID, anthropic.MessageBatchDeleteParams{})
```